`join()`, `callOut()`, `mute()` and `muteAll()` are the four `ZoomMtg` methods with rate limits in Zoom Meeting SDK Web Client View, according to the `zoom-meeting-sdk-web-client-view` skill in the partner-built Zoom plugin. `ZoomMtg` is the global singleton behind Client View's full-page meeting interface. The skill gives `join()` a limit of 10 seconds and `callOut()` the same 10 seconds. For `mute()`, which acts on a specific user, the limit is 1 second, and for `muteAll()` it is 5 seconds.